# Glossary: Six Terms From "The Claude Code guide for startups"

These entries explain terms as they are used in Michael Segner's guide of August 20, 2026.

**Fan-out.** Work split into many pieces from one plan. Commure's Tanay Tandon said migrations that used to consume many dev cycles became a plan and a fan-out finished in a couple of hours. He also described an engineer invoking a Claude skill to open a PR removing each feature flag already released to everyone, with its associated code, then reviewing the results.

**File vs embedding approach.** An Anthropic approach that inspired Omni, according to Chris of Omni, to keep its product simple and avoid much of the complexity of a RAG (retrieval-augmented generation) pipeline. Omni also adapted Claude Code's parallel-work concepts into its UI.

**Git worktree.** An ordinary directory with its own checked-out branch. Several can be worked in simultaneously while sharing one repository's single .git object store.

**Model velocity.** Higgsfield CEO Alex Mashrabov's phrase for the constant arrival of video and image models, each needing new skills, evaluations, routing logic and production testing. He said Claude Code compressed the cycle from days to hours, with same-session production fixes, leverage that matters against competitors with 10x the headcount.

**Overfitting.** The flaw that CTO Uriah Israel found in the first version of Cainex's Claude Code loop for medical coding, which encoded specific cases and piled up patches. Cainex then forced general principles and capped the specifics allowed in a change.

**Self-learning revenue engine.** Kareem's description of Clay, which he said learns more with use about a customer's best customers, what to say, and what has and hasn't worked. He called self-improvement the moat for any company right now and said the race is to reach distribution fastest.